**Telling an Asana success from an Asana error**

When an Asana REST API call fails, the response has the shape `{"errors": [...]}`; when a read succeeds, it has the shape `{"data": ...}`. Outgoing writes mirror the read format by nesting their fields in an object, and they can place `opt_fields` or `opt_pretty` in an optional object beside it:

```
{"data": {...}, "options": {...}}
```

Anthropic's asana-api skill, part of the asana plugin in the claude-tag-plugins repository, records these shapes built on the `data`, `options` and `errors` keys.